Halving the base price of Claude Opus 5.6 gives $2 for each million input tokens and $10 for each million output tokens. One model in Anthropic's current lineup sits at exactly that price, earns a Fast comparative latency rating where Opus 5.6 is Moderate, and is positioned as the best blend of speed and intelligence. Developers reach it on the Claude API as `claude-sonnet-5-6`, and its name is Claude Sonnet 5.6.